Sofia, a sales director, notices a gap in the deal review playbook she installed in Claude Cowork. It never calls out large deals that have slid backward, and she keeps adding that note by hand. She would rather not rebuild the whole thing.

Her playbook is a skill, a reusable folder of files that teaches Claude a particular kind of work, and an installed skill can be changed in conversation. She gives Claude the correction and asks it to update the skill:

```
Add a step that flags any deal over $100K that slipped two stages — that always matters.
```

Claude makes the update to the skill. One step is left for Sofia: she has to save the skill in order to keep the change.